Meeting two out of three conditions is not enough. Picture a Claude-based assistant for one field that draws its answers solely from sources its developer controls and declines all other requests, yet never checks a reply against those sources. On Claude Platform, where offerings are classified as promptable or non-promptable, that product misses the non-promptable requirements for its type. Controlled sources, a check of each reply against them, and declining everything else must all be present for a domain or company-data assistant to be non-promptable.